With async tools in use, a Claude Managed Agents session can report the same refusal more than once. Normally a refusal (a safety classifier's decline) ends the turn and appears on a `session.status_idle` event. Under async tools, idle events that come later can carry that refusal again, so finding `refusal` in `stop_reason.type` or `stop_details.type` doesn't prove that a new decline happened. The script and thread rules for async tools govern this repetition.